**Who does the waiting? A short lesson on scripts in Claude Managed Agents**

Picture a receptionist who phones a supplier and gets put on hold. Until the supplier picks up, the visitors at the desk go unanswered. An ordinary tool call in Claude Managed Agents works the same way: the agent is held up until the result arrives, and it can neither answer you nor do other work.

Async tools, a beta feature available on select models, hand the hold music to someone else. The agent writes a short **script** that calls the tool, and Anthropic's servers run that script. The script sits waiting for the result while the agent keeps working and replying to messages.

The delegation is total. In a session with async tools, the agent has no direct way to call its built-in tools, its MCP tools or its custom tools. A script is the route to all three kinds, and calls to any of them can run while the agent carries on.

Results travel back along the same route. The tool returns its result to the script that made the call, and what the agent reads is the script's output. Your application sees neither piece of that middle layer, because no session event shows a script or its output.

When the agent is waiting, three things bring it back:

1. A script gives output.
2. A script ends.
3. A message arrives.

After any of these, the agent picks among responding, starting more scripts and waiting again. In the analogy, the receptionist looks up when the assistant passes a note, when the assistant hangs up, or when a new visitor walks in.